Three routes to closing a spend limit increase request look the same in the Claude API's beta request object: an API call that approves or denies it, an action by an admin in claude.ai, and an action by Anthropic. All three differ from automatic approval, and all are reported as `{"type": "decision"}`. A request that nobody has resolved yet shows `null` in the same place. The field that carries this information is `resolution`.